Four contractors and two full-time engineers start next month, and their team lead dreads the stretch when newcomers are lost in code they have never read. He asks how other teams shortened it.

Bubble, the no-code app development platform, addressed onboarding in its Claude customer case study. The majority of Bubble's engineers adopted Claude Code, and all new hires are onboarded to it on day one. The case study reports that bringing new engineers and contractors up to speed on an unfamiliar codebase became meaningfully faster, though it attaches no number to the gain. Zachary Tessler, AI Engineering Lead at Bubble, said: "Everyone's had Claude Code from the start, but it's hard to imagine doing it the old way now." The practice the team lead could borrow is introducing Claude Code on a hire's first day.